# Design note: platform, model and retention constraints for Managed Agents sessions

This note records the conditions that apply before building on Claude Managed Agents sessions. A session is an agent instance within an environment that keeps conversation history.

## Release status and platforms

Claude Managed Agents is a beta feature, and its beta header is `managed-agents-2026-04-01`. Four platforms offer it, each in beta:

| Platform | Status |
| --- | --- |
| Claude API | beta |
| Amazon Bedrock | beta |
| Claude Platform on AWS | beta |
| Claude Models on Google Cloud (Anthropic managed) | beta |

Amazon Bedrock and Claude Platform on AWS are separate entries. Bedrock carries a caveat: most of the standard session samples must be changed to work there, and some of the general session guidance doesn't apply. A Bedrock build should begin from the guidance written for Claude Managed Agents on Amazon Bedrock.

## Model choice

Twenty models are supported. Those with version 5 names are claude-fable-5-2, claude-mythos-5-2, claude-fable-5-1, claude-mythos-5-1, claude-fable-5, claude-mythos-5, claude-opus-5-6, claude-opus-5-5, claude-opus-5, claude-sonnet-5-6, claude-sonnet-5-5, claude-sonnet-5 and claude-haiku-5-5. Those with version 4 names are claude-haiku-4-5-20251001, claude-opus-4-8, claude-opus-4-7, claude-opus-4-6, claude-sonnet-4-6 and claude-opus-4-5-20251101. The remaining one is claude-mythos-preview. Two IDs include a date suffix, so configuration should carry claude-haiku-4-5-20251001 and claude-opus-4-5-20251101 in full.

## Data retention

Zero Data Retention (ZDR) does not cover Claude Managed Agents, apart from self-hosted Managed Agents under Legacy ZDR. A session is a stateful resource, and its transcript stays until you delete it. If the application should not keep old transcripts, the design has to include a deletion step.